A mobile team is entering a two-week code freeze, and Amara, its lead, has a daily automated code review that will have nothing to look at. She is about to remove it and rebuild it afterward from a copy of the prompt.

Amara doesn't need to delete anything. Her review is a local scheduled task in Claude Code Desktop, and its detail page has a **Status** control that toggles between Active and Paused. Setting it to Paused stops the scheduled runs, and setting it back to Active resumes them.

To find the control, she opens the **Code** tab, clicks **Scheduled** in the sidebar (labeled **Routines** if the app shows the earlier name), and clicks the review task in the list. She switches **Status** to Paused at the start of the freeze and returns it to Active when commits begin again.